**Q: How does crm-autopilot present a suggested field edit? I want to see old value, new value and why.**

That is how the cleanup example for crm-autopilot, in Anthropic's Small Business plugin, frames it. Each proposed field change appears side by side as current → proposed, names the HubSpot property, and cites the email or meeting that serves as evidence. For the made-up "Acme Q2 Expansion" deal, the two field proposals read:

- `hs_next_step`: "send pricing" → "wait for legal review sign-off." (the next-step field; the Apr 18 email shows pricing was sent and confirmed by Sarah)
- `closedate`: May 15 → June 15 (the close date; Sarah's Apr 18 email says "should be mid-June.")